Inline agents are the agents that a workflow, a program written by the session's agent, defines for itself in Claude Managed Agents (beta). The tools, MCP servers, and skills of an inline agent are a subset of the session agent's. It gets the full set, although the API makes no guarantee of that. Its tools retain their permission policies, and it uses its MCP servers with the credentials that the session resolves for them.